Someone working in Claude who needs a company's profile, its financials or its contacts can reach that D&B data through a connector from the Claude marketplace. The same connector also provides news, trigger events, technologies in use and website visitor intelligence, all accessed directly within Claude. Its listing appears under the name D&B Hoovers.